Kenji, a build engineer at a logistics firm, is adding two automated pull request reviews, one for newcomers and one against a team checklist. He wonders whether each needs its own runner, permissions and checkout settings.

In the Claude Code Action solutions guide (`docs/solutions.md` in `anthropics/claude-code-action`), the external contributor review and the PR review checklist examples share the same setup:

```yaml
runs-on: ubuntu-latest
permissions:
  contents: read
  pull-requests: write
  id-token: write
steps:
  - uses: actions/checkout@v6
    with:
      fetch-depth: 1

  - uses: anthropics/claude-code-action@v1
    with:
      anthropic_api_key: ${{ secrets.ANTHROPIC_API_KEY }}
```

Both run on `ubuntu-latest`, check out with `actions/checkout@v6` at `fetch-depth: 1`, and then run `anthropics/claude-code-action@v1` with the API key taken from the `ANTHROPIC_API_KEY` secret. The external contributor job adds an `if:` condition, and as written it doesn't run Claude on pull requests from forks.